Reviewing how a Zoom Phone account is administered calls on APIs such as List phone users, List phone sites, List phone roles, List members in a role, List setting templates, List calling plans, List billing accounts, List users in directory, List external contacts, List blocked lists, Get alert setting details, List SMS campaigns and List an account's Zoom Phone settings. According to the partner-built Zoom plugin's Classic OAuth Scopes reference (anthropics/knowledge-work-plugins on GitHub), the OAuth scope for reading this data is `phone:read:admin`.